**Blank Metal: Profile of a Small Firm That Runs on Claude**

Blank Metal is an AI-native engineering firm that helps enterprises take AI from pilot to production. Founded in 2025 and based in North America, it is a small professional services company of 30 people. The team runs its own operations on Claude before it deploys anything for a client.

In a customer Q&A with Anthropic, Elli Rader, the firm's Chief Revenue Officer, described how three Claude products divide the work. Claude Cowork is the primary tool, and the team handles client-facing deliverables, internal workflows and daily tasks there. Claude Code is where the developers work. Rader said every engineer is fully committed to it and that it powers around 90% of the engineering work across internal projects and client builds. The API is what gets deployed for client implementations.

Rader argued that this matters because of the firm's size. "For a small company, Claude is a structural advantage," she said. By her account, data analysis, forecasting and research that once took days are finished in minutes. Repetitive tasks that used to demand someone's full attention run in the background, which frees people for higher-leverage work.

The firm also teaches the two products its staff use every day. It has trained more than 700 people in Claude Code and Claude Cowork, and Rader gave the count as about 710 as of June 1. She added that a good amount of the team has an edtech background and that the lead AI engineers used to be teachers.